**Q: Since canva-creator schedules my social posts in HubSpot, it must queue my campaign emails there too. Correct?**

That part is not correct. In Stage 5 of the canva-creator skill, from Anthropic's small-business plugin, only social posts are staged in HubSpot. Email content is not staged.

For each email row on the calendar, the skill shows the approved subject, preheader and body inline, grouped by send date. You copy them into your own email tool, and the skill names HubSpot Marketing Email, Mailchimp, Gmail or M365 as destinations. Social staging itself requires HubSpot Marketing Hub Professional; on Starter or Free, the skill skips Stage 5 and exports a CSV instead.